Lucía, a junior associate, dislikes the ownership clause in a counterparty's licensing draft. Her instinct is to delete it and paste in her firm's preferred version. A partner warns that this may slow the deal down.

The `/ip-clause-review` skill in the ip-legal plugin of Anthropic's claude-for-legal repository sides with the partner. It tells Claude to edit at the smallest possible granularity, because "a redline is a negotiation artifact, not a rewrite." According to the skill, wholesale clause replacement is aggressive, forces the counterparty to re-read the whole clause and discards the parts of their drafting that were fine. Surgical edits, such as striking a word, inserting a phrase or restructuring a subclause, signal specific asks and are faster to read, understand and accept.

Claude's default is the smallest edit that achieves the playbook position, and the rule for close calls is "When in doubt, smaller."